Hidden instructions on a web page can try to steer a browser AI into deleting important files or sharing bank information. This is prompt injection, and Anthropic names it as a risk for Claude in Chrome. The company reports testing its built-in defenses against real attacks, yet says the protections "aren't foolproof," since attack vectors keep evolving and Claude may hallucinate and take unintended actions. Testing results and possible attack scenarios have been shared so that users can make informed decisions.